**Q: If I load the Replay Theater mod in Claude Code, it pauses each of Claude's edits until I've looked at the diff, right?**

No. According to its README, Replay Theater only watches: it never blocks, changes or delays an edit. While a turn runs, the mod records each file edit Claude makes through the Edit, Write and MultiEdit tool calls. For each one it keeps the file and the text before and after, and you review those records once the turn is over.

Recording happens when the tool is called, so an edit that you then deny, or one that fails, still shows in the replay. The MultiEdit path is untested, and Claude Code 2.1.280, the version the mod was built and tested on, has no MultiEdit tool.